How should a finance analyst word next quarter's estimate of departing customers when his planning colleagues want something to budget around? A single figure would be convenient, but past quarters have moved around and he does not want to sound surer than he is. The statistical-analysis skill in Anthropic's data plugin tells Claude to prefer ranges over single point figures in order to avoid false precision, which is a number that implies more certainty than is warranted. The skill's example phrasing is "We expect churn between 4-6% based on historical patterns", where churn means customers leaving. That sentence gives a lower and an upper bound and says what the expectation rests on. The 4-6% belongs to the example, so the analyst would put in the bounds that his own history supports.